Three controls appear on the mockup for a wedding catering planner: a box for notes, venue photos and menus, a field for the goal, and a Stop button. The developer wants to know what each should send to the agent.

Claude Managed Agents (in beta, header `managed-agents-2026-04-01`) has a user event for each:

- The box sends `user.message`, which carries text, image, or document content.
- The goal field sends `user.define_outcome`, which defines an outcome for the agent to work toward, such as a seating-aware menu plan.
- The Stop button sends `user.interrupt`, which stops the agent while it runs.

The Stop button needs a careful label. A session whose agent has dynamic workflows turned on can have workflow runs, and `user.interrupt` ends none of them. The interface shouldn't tell a caterer that a workflow run is over just because Stop was pressed.